**Q: I created a vault and put my GitHub MCP credential in it. Now what? Is there a separate "attach" call after the Claude Managed Agents session starts? (Java)**

You attach it while creating the session. In Claude Managed Agents, a vault is the object that holds credentials such as the GitHub MCP credential. With the Anthropic Java SDK's beta API, call `.addVaultId(vault.id())` on the very same `SessionCreateParams` builder that mounts the repository, so a single `create` request carries both:

```java
var session = client.beta().sessions().create(SessionCreateParams.builder()
    .agent(agent.id())
    .environmentId(environment.id())
    .asyncTools(BetaManagedAgentsSessionAsyncToolsEnabledParams.builder().build())
    .addVaultId(vault.id())   // vault with the GitHub MCP credential
    .addResource(BetaManagedAgentsGitHubRepositoryResourceParams.builder()
        .url("https://github.com/org/repo")
        .mountPath("/workspace/repo")
        .authorizationToken("ghp_your_github_token")
        .build())
    .build());
```

Here `vault` is the object returned earlier by `client.beta().vaults().create(...)`.